Locating the header for a Zoom Windows Meeting SDK feature starts from the feature's name. Audio is declared in `meeting_audio_interface.h` and chat in `meeting_chat_interface.h`, both instances of the pattern `meeting_[feature]_interface.h`. The Zoom plugin in anthropics/knowledge-work-plugins, in its SDK architecture guide for Windows, tells developers where to look for these files: the folder `SDK/x64/h/meeting_service_components/`.